No separate update call is needed to give a brand-new workspace your own Amazon S3 bucket. The workspace can start out on Enterprise Frontier Safeguards (beta) with the bucket attached, including in an organization with Legacy Zero Data Retention, although the attach doesn't take effect right away. To do this, put the attach request's `inference_data_privacy` settings (`InferenceDataPrivacy` for C# and Go, `inferenceDataPrivacy` for Java and PHP) into a Claude Admin API Create Workspace request. Should it return `workspace_created_incomplete`, the workspace is already there and the request must not be repeated.